A ski resort's snow-report writer runs on Claude Haiku 5.5. In Anthropic's prompting best practices, its developer spots two ideas worth trying. One mentions no model at all, and the other is tied to a different Claude model by name.

The two have different standing. A technique that names no model applies to current Claude models generally, so the first idea covers Claude Haiku 5.5. A technique that names a model should be treated as measured on that model. Before applying it to another model, the developer should test it against their own evaluations, meaning test cases that reflect the product's real work.

For the resort, that means running a set of past mornings' weather readings through Claude Haiku 5.5 with and without the second technique, comparing the reports, and adopting it only if the results hold up.